**Taking back something you sent to Claude in Slack**

To withdraw an instruction from Claude, post another reply like "ignore that, do X instead", or open a fresh thread to get a clean session. Slack's edit and delete actions aren't a dependable way to do it with Claude Tag, which read the message when it was first sent. Claude is never told about a deleted reply. It does see an edit, but only as a further update that it might or might not follow, and work already underway is not reversed by it.